A `data` string starting with characters like `JVBERi0x` in a Claude Platform web fetch result is not corrupted output. It means the fetched URL pointed to a PDF, such as a research paper, and the web fetch tool returns PDFs encoded in base64. To tell such results apart from plain text ones, inspect the document block's `source`: a PDF carries the type `base64` and the media type `application/pdf`.

```json
"content": {
  "type": "document",
  "source": {
    "type": "base64",
    "media_type": "application/pdf",
    "data": "JVBERi0x..."
  }
}
```